**Our Bedrock traffic from Claude Desktop goes through an internal gateway, and users sign in with our identity provider. Nobody sees `/resume` in SSH sessions. It all ends up at Bedrock anyway, so why is it hidden?**

To resume a Claude Code session that is saved on an SSH host, the device must send requests straight to Amazon Bedrock. That means `inferenceProvider` is `bedrock` or `mantle`, and `inferenceBedrockBaseUrl` is either unset or names Amazon's own Bedrock endpoint.

A proxy or gateway address doesn't count, and it hides `/resume`. Identity provider sign-in needs a proxy address, so it doesn't qualify either. Your setup is excluded on both counts. The feature also requires Claude Desktop 6.28899.6 or later and a Linux or macOS host.